The `cold-start-interview` skill in the privacy-legal plugin of Anthropic's claude-for-legal repository asks, "Who'll be using this plugin day to day?" and offers three answers. Option 1 is a lawyer or legal professional: an attorney, a paralegal, or privacy ops working under attorney oversight. Option 2 is a non-lawyer with attorney access: a non-lawyer in the DPO (data protection officer) office, a privacy program manager, or a founder handling privacy with an in-house or outside attorney to consult. Option 3 is a non-lawyer without regular attorney access, who handles the work alone.